**Why a Claude Code mod's authorized request can fail after a redirect**

A request from a Claude Code mod can carry an `Authorization` header and still fail if the server redirects it to a different origin. At that hop the header is removed, along with every other header the mod set except `accept`, `accept-language`, `content-type`, and `user-agent`. This is the redirect behavior of `$.http.fetch` in the mods API, the `$` argument of a hook. The same method follows at most five redirects.